Publishing a Sign in with Claude app (beta) requires proof of just one domain, the one that the app's homepage is on. A redirect URI, the address that the browser returns to after sign-in, can be on a different domain at that point, such as one belonging to an authentication vendor. Once the app is live, a new non-local redirect URI does have to be on a proven domain.